**`ZoomCobrowseSDK.init`**

`ZoomCobrowseSDK.init` initializes the customer side of the Zoom Cobrowse SDK, according to the Cobrowse get-started guide in the partner-built Zoom plugin for Claude (anthropics/knowledge-work-plugins). It takes a settings object and a callback that receives `success`, `session` and `error`. When `success` is true, the `session` object is available. Otherwise `error` describes why initialization failed.

```javascript
ZoomCobrowseSDK.init(settings, function ({ success, session, error }) {
  if (success) {
    console.log("SDK initialized successfully");
    // session object is now available
  } else {
    console.error("SDK init failed:", error);
  }
});
```